**Keeping a user signed in inside an MCP App's iframe**

A user who is signed in to your website in another tab shouldn't be assumed signed in when an MCP App embeds that site in Claude. No session comes from Claude, and asking the browser for access through `document.requestStorageAccess()` fails. For a session that lives in the frame, mark the session cookie `SameSite=None; Secure; Partitioned`. The frame also needs storage: `localStorage`, and cookies where the browser permits them in embedded sites. The setting that enables this is `ui.domain` on the view's `ui://` resource.